Bypassing cached content when Claude fetches a web page requires a web fetch tool version that has the `use_cache` field. In the beta Messages API of Claude Platform, the `web_fetch_20250910` and `web_fetch_20260209` definitions lack it. Two versions accept it: `web_fetch_20260309` and `web_fetch_20260318`. The cache should be skipped only for rapidly-changing sources or on a user's explicit request for fresh content.

```json
{
  "type": "web_fetch_20260318",
  "name": "web_fetch",
  "use_cache": false
}
```